**The `principal_emails` table**

`principal_emails` is a Claude apps gateway table that contains personally identifiable information (PII). For each principal, meaning a developer who uses the gateway, it stores the last-seen email, display name and identity provider (IdP) groups. Data is retained for `admin.identity_retention_days`, counted from the principal's last activity, with a default of 90. The gateway's hourly sweep enforces this window. The default in `gateway.yaml` form:

```yaml
admin:
  identity_retention_days: 90
```